`terminal_type` and `is_remote` describe where Claude Code usage took place in a Claude Code Analytics API record. `terminal_type` names the terminal or environment, with `vscode`, `iTerm.app` and `tmux` as example values. `is_remote` is `true` when the usage came from remote Claude Code sessions and `false` when it came from local sessions.

```json
"terminal_type": "vscode",
"is_remote": false
```